**Our executor does one browser action per round trip, so I planned to run Claude's first call and ignore the rest. Fine?**

That plan fails, because the Claude API rejects the next request unless every `tool_use` block has a matching `tool_result`. Ask for fewer calls instead: set `disable_parallel_tool_use` to `true` inside `tool_choice`. With the browser use tool (`browser_toolset_20260801`), Claude then returns at most one member call per turn, which fits an executor limited to a single call each round trip.

The price is more round trips. A search that could arrive as `left_click`, `type`, and `key` in one turn is spread across three turns.